Between 3 and 5 years of historical financial statements are needed before a discounted cash flow (DCF) model can be built with the Financial Modeling Suite for Claude. The forward-looking inputs are revenue growth assumptions, operating margin projections, capital expenditure forecasts and working capital requirements. Either a terminal growth rate or an exit multiple must be supplied as well, along with the three components of the discount rate: risk-free rate, beta and market premium. These input requirements belong to `creating-financial-models`, a custom skill in Anthropic's claude-cookbooks repository.